**I got a plain `ValueError` instead of an API error after asking Claude for a lengthy non-streaming reply in Python. I figured the Claude API had rejected it. How do I get past this?**

The Anthropic Python SDK raises a `ValueError` itself when it expects a non-streaming request to take longer than approximately 10 minutes. Either of two changes disables that error: pass `stream=True`, or override the `timeout` option on the client or on the request.

```python
client.with_options(timeout=1800.0).messages.create(
    max_tokens=1024,
    messages=[{"role": "user", "content": "Write the full report."}],
    model="claude-opus-5-6",
)
```

Consider streaming first. A longer timeout silences the check, but some networks might drop idle connections, which can make the request fail or time out with no response.